`"latest"` is the default value of `version` in a Claude Managed Agents (beta) skill reference, meaning an entry in the agent's `skills` array. The field also accepts a specific version number. It is optional, and it applies to pre-built Anthropic skills as well as custom skills; it is not reserved for custom ones. These two entries are therefore equivalent:

```json
{ "type": "anthropic", "skill_id": "docx" }
{ "type": "anthropic", "skill_id": "docx", "version": "latest" }
```